The `low` effort level makes Claude Sonnet 5.5 keep its thinking short, and in agentic work the model can skip verifying a change at that level. Effort is the main control for how much the model thinks, so lowering the level is the way to get less thinking. A system prompt that asks Claude Sonnet 5.5 to think less doesn't reliably reduce its thinking.